When a multi-agent system is reduced to one loop with Anthropic's single-agent-loop-kit, the component that becomes that loop is the one in front of the subagents, whether it is a router, orchestrator, intent classifier or planner. The kit observes that this component usually has the system's longest prompt, carrying rules added by every team. Most of the surrounding code that picks which agent runs, carries context between agents and combines their answers disappears as subagents fold, and the audit records it as "glue". The front component itself receives an inventory row with the verdict `main`.